# Handover memo for a new Claude for Government tenant administrator

You are taking over a tenant that went through releases 2026.11.24.1, 2026.12.02.1 and 2026.12.04.1. Four things from that period are likely to come up.

**Mail from Anthropic.** Watch for messages whose sender is **Claude for Government**. Release 2026.11.24.1 introduced them, and they tell administrators about service incidents and product updates.

**Reports of a forced sign-in.** Colleagues may mention being signed out of the Admin Console or the account pages. Release 2026.12.02.1 changed browser sign-in, and everyone with an older browser session signed in again once. Tenant administrators who had switched to a different organization also had to pick it again once. Both were one-time steps.

**Larger Analytics API responses.** Anyone who scripts against the Analytics API should know that its default page size grew in release 2026.12.02.1. Leaving out `limit` used to return 20 rows a page, and it now returns up to 1,000.

**The web import in new organizations.** Whether a new organization starts with the Claude for Government Web import turned on depends on two conditions set by release 2026.12.04.1:

| Tenant already uses the import | Members came from more than one organization in the web app | New organization starts with the import on |
|---|---|---|
| Yes | No | Yes |
| Yes | Yes | No |

The change covered only tenants that already use the import. When members aren't offered the import, ask Anthropic to turn it on.